**Decision Guide: The Claude Security App or the Claude Code Plugin**

Anthropic offers Claude Security in two forms, and they differ in who can use them and which model does the scanning.

The first form is the Claude Security app on Claude.ai. Claude Security is in public beta for Claude Enterprise, where it scans a codebase with Claude Mythos 5.1, validates the findings, and suggests patches for the team to review and approve. The second form is the Claude Security plugin for Claude Code, which is in beta for all Claude Code users.

**Do you want scans run by Claude Mythos 5.1?** Use the app. It is the only place where scans powered by that model are available. Anthropic calls Claude Mythos 5.1 its most cyber-capable model, and Claude Security scans run on it for all Enterprise customers.

**Do you lack direct access to Claude Mythos 5.1?** For an Enterprise customer using the app, that is no obstacle. Anthropic says customers get Mythos-quality vulnerability findings without needing direct access to the model.

**Do you want to work inside Claude Code?** Use the plugin. It scans, validates, and patches directly in Claude Code, and all code stays inside your environment.

**What does the plugin scan with?** It uses only the models available in your Claude Code account. Installing the plugin does not bring scans powered by Claude Mythos 5.1 into Claude Code.